Each explanation of risk can be traced back to the data as it stood that morning, and risk managers sign off only after reviewing the drafted commentary. Those two results are what Anthropic gives as the outcome of putting agents to work in middle-office risk management, in its guide titled "The AI investment firm".